Print-shop software offers three paper weights and handles one job kind in this flow. Today a normalizing function maps answers like "about 120" back onto the menu. The developer then tried listing whole objects, such as a size-and-weight pair, as the allowed choices and got a 400 error.

Structured outputs on the Claude API, which make Claude follow a JSON Schema, support `enum` for a fixed list and `const` for a single value. The output matches them exactly, so the normalizer can go. Allowed values must be strings, numbers, booleans, or nulls, and complex types within an enum cause the 400 error. Splitting the pair into simple fields fixes it:

```json
{
  "type": "object",
  "properties": {
    "job": { "const": "flyer" },
    "size": { "enum": ["A4", "A5"] },
    "weight_gsm": { "enum": [90, 120, 170] }
  },
  "required": ["job", "size", "weight_gsm"],
  "additionalProperties": false
}
```

Some rules and limits differ on Claude 5.5 and earlier models.